# Troubleshooting Failed Uploads in Create Plugin Version

Create Plugin Version (`POST /v1/organizations/plugins/{plugin_id}/versions`) belongs to Claude's Plugins API for Claude Enterprise organizations. When an upload fails, look first at `error.details.error_code` in the response body. The endpoint has six codes of its own and can also return the general HTTP errors.

| HTTP status | `error_code` |
|---|---|
| 400 | `cmek_key_disabled` |
| 400 | `cmek_key_network_blocked` |
| 400 | `unsupported_charset` |
| 403 | `sandbox_egress_restricted` |
| 409 | `skill_name_taken` |
| 503 | `registration_pending` |

## 409 with `skill_name_taken`

This refusal applies to a Plugin in the organization's library marketplace. The uploaded version adds a skill, and an organization skill already has that name. The existing skill is one that this API does not list, so API listings will not reveal it. The response gives the conflicting name in `details.skill_name`.

## 503 with `registration_pending`

The upload was not lost. The version has been stored, but it cannot be used yet. Creating a version on the same Plugin later completes it.

## Repeated attempts and the rate limit

Every further call counts toward a limit of 60 requests per minute. That limit applies per organization, and all Plugins API requests that create, change, or delete something share it. A script that repeats uploads is therefore drawing on the same allowance as any other tool in the organization that modifies Plugins through the API.